# Troubleshooting: Claude Tag reacted with an emoji but nothing else has appeared

**Symptom.** You @-mentioned Claude Tag in a Slack channel. An emoji reaction showed up on your message, but you see no working indicator and wonder whether the request was lost.

**What the reaction means.** Claude adds the emoji within a few seconds of a channel @-mention to confirm that it picked the message up. At that point your message has gone to the channel's own session, which is the session Claude works from at the channel's top level.

**What happens next.** There are two paths, and both lead to a thread under your message:

1. Claude answers directly in that thread.
2. Claude starts a working session in that thread. It takes this path when the request needs investigation, tools, or a longer exchange.

**How to read the thread.** The working indicator, which carries a **Stop** button and sits at the bottom of the thread, appears once a working session starts. A reaction with no indicator therefore does not mean Claude missed you. It means Claude has the message and is either still deciding what to do or writing a direct answer in the thread.

**What to do.** Open the thread under your message and look for the reply there. If the indicator is present, a working session is under way and the work will be posted in that thread.

**If you never tagged Claude.** An untagged channel message carries no promise of a response. Claude replies on its own only to the channel messages it judges warrant one, so include `@Claude` when you need a guaranteed answer.